For new hires at a bakery-ordering startup, Sven is writing a short quiz about the agent that remembers each café's standing croissant order. One draft question reads: "True or false: the feature that keeps these orders between conversations qualifies for zero data retention." He needs the answer key.

The answer is false, with one exception. The feature is memory stores in Claude Managed Agents, currently in beta, and it is not eligible for zero data retention (ZDR). Managed Agents sessions are stateful resources, and their transcripts persist until the developer deletes them. A workload that requires ZDR therefore can't depend on memory stores.

The exception is self-hosted Managed Agents under Legacy ZDR. Platform limits still apply to it: on Claude Platform on AWS and Claude Models on Google Cloud (Anthropic managed), sessions on self-hosted environments can't use memory stores.